**Q: The MCP Python SDK already gives me a client session. Why would I put my own class around it? It looks like needless indirection.**

The reason is cleanup. In the Model Context Protocol (MCP) Python SDK, the Client Session is the live connection to the MCP server, and it needs careful resource management: connections have to be cleaned up properly once you're finished with them. A custom MCP client class wraps the session and takes care of all that cleanup automatically, so the code that lists and calls tools doesn't have to. The Claude Academy course "Introduction to Model Context Protocol" follows this pattern, with a wrapper class named `MCPClient` that your code enters using `async with`.